To account for every project in standalone Claude Design, an organization owner has to ask members to check their own before December 14, 2026. No full list of projects and owners is available in the standalone version or in move results, and a download won't contain other people's private projects. Those projects do reach Claude through "Move everything." In the results, rows carry no owner name, and anything the organization owner can't open appears as "Private."